**Passing arguments to the credential helper in Claude Desktop on 3P**

By default, Claude Desktop on 3P (third-party mode) runs its credential helper script without arguments. From version 2.110.0, an administrator can supply a list of strings, one argument per entry, which the script receives in the listed order. Arguments are visible in the diagnostic report and to other processes on the device, so they must never contain secrets. A list delivered by a bootstrap server may need user approval before it applies. The setting is "Helper script arguments", under the key `inferenceCredentialHelperArgs`.